Six top-level keys organize the JSON file that explains a blind comparison between two skills. The verdict is summarized in `comparison_summary`. What helped and what hurt appear in `winner_strengths` and `loser_weaknesses`. Scores go in `instruction_following`, proposed changes in `improvement_suggestions`, and execution patterns in `transcript_insights`. This is the output format specified for the Post-hoc Analyzer agent of the skill-creator plugin.